**Q: Where does the Claude Agent SDK put session transcripts?**

In `~/.claude/projects/` by default. If the `CLAUDE_CONFIG_DIR` variable is set, the location changes: transcripts go to the `projects/` directory underneath whatever path `CLAUDE_CONFIG_DIR` points to. Each concurrent session's `claude` CLI subprocess has a transcript file of its own.

On a container's own filesystem, files in either location don't outlive a restart, a scale-down, or a move to another node. If transcripts have to follow a session from one host to another, configure a `SessionStore` adapter, which is the Agent SDK's mechanism for persisting transcripts across hosts.